`--dry-run` turns `ant apply`, the `ant` CLI command for managing Claude API resources as files, into a preview. The plan is printed and the command exits; no resource is changed and the `claude-lock.json` lockfile is not written. In a pull request job, point it at the project directory so reviewers can read what the merge would do:

```bash
ant apply --dry-run .
```

Treat the output as information only. The exit code is 0 even for a blocked plan, so a passing job does not prove that the later apply will go through.